**I've read the headline numbers about HubSpot and Claude, but I'm curious about the softer stuff. Did anything change that isn't a percentage or a time saving?**

The HubSpot case study on Claude names three such results. HubSpot built hundreds of Claude projects across its teams, using them to centralize context and best practices. Developer onboarding accelerated, which let new engineers ship to production faster. In customer success, conversations with customers shifted from being focused on the product to being focused on business outcomes. These are listed alongside the quantified results on productivity and troubleshooting time as things HubSpot achieved with Claude.